**Q: Could someone explain, in plain steps, how an agent in a self-hosted Claude Managed Agents sandbox can make authenticated calls without the container ever holding the credential?**

Move the authenticated call to your side. The piece that does it is your orchestrator, meaning the process that reads the session's SSE event stream.

1. Declare a custom tool on the agent.
2. The agent asks to use it by emitting `agent.custom_tool_use`.
3. When that call is allowed, the orchestrator executes it with its own credentials.
4. The orchestrator responds with a `user.custom_tool_result` event.

The container never sees the API key, token or service-account credential. This suits self-hosted sandboxes, where vault `environment_variable` credentials are not yet supported. In a cloud environment, check first whether such a vault credential does the job.